A small technical team at a fintech company has never run an autonomous AI system in production. Their team lead is tempted to launch with an ambitious system that does many jobs at once, and asks whether a modest start would waste time.

Anthropic's October 30, 2025 article "Building AI agents for financial services" advises starting with agents that handle one straightforward task. Its examples are flagging unusual transaction patterns, monitoring compliance deadlines and automating document classification. The article describes such low-risk deployments as valuable learning experiences: teams gain a practical understanding of agent capabilities, limitation patterns and integration requirements, and technical staff learn to fine-tune prompts and monitoring systems where mistakes are learning opportunities rather than costly errors. When the team later takes on higher-risk use cases, the article says, its capabilities and confidence will rest on experience rather than theoretical assumptions.